**Q: We're doing a gradual rollout, so a long conversation might go from Claude Fable 5.1 to Claude Fable 5.2 and, if we roll back, return to 5.1. Is the model's reasoning preserved both ways?**

Only one way. Moving a conversation forward from Claude Fable 5.1 to Claude Fable 5.2 keeps the reasoning it already has.

Rolling back is lossy. Claude Fable 5.1 can't read the thinking blocks that Claude Fable 5.2 produces, so the reasoning Claude Fable 5.2 added is dropped for turns on the older model. The Claude API does this without an error and the request succeeds, so don't count on a failed request to signal the loss.